**Q: Where should the transcript live while my Python agent goes back and forth with Claude? Total beginner here, sorry if this is obvious.**

Keep it in one list called `messages`. Seed the list with the user's request, then add each new turn with `append` rather than reconstructing the array for every call. Handing that same list to `client.messages.create` means each request carries the complete prior context.

```python
messages = [{"role": "user", "content": "Check what I have on Monday, March 30, 2026."}]

response = client.messages.create(
    model="claude-opus-5-6",
    max_tokens=1024,
    tools=tools,
    messages=messages,
)
```

Here `tools` is your list of tool definitions. After a tool runs, append Claude's reply and then the tool's result to `messages`, and pass `messages=messages` again on the next request. The list grows with each turn of the agent's loop.